**`continuousAccessEvaluation` set to `enabled`**

On a local Microsoft 365 connector entry in Claude Desktop on 3P, `continuousAccessEvaluation` defaults to `enabled`. With this value the connector requests Microsoft Graph tokens that are capable of Continuous Access Evaluation and live up to about 28 hours. They stop working within minutes once an administrator revokes the user's sessions or disables the account in Entra. If the tenant enforces an IP named-location or Global Secure Access compliant-network Conditional Access policy, the tokens also fail when used from outside that network. Claude Desktop honors the field from version 1.49585.0; earlier versions ignore it.